# Choosing a proxy mode for the Claude apps gateway when the proxy refuses IP addresses

The Claude apps gateway signs developers in through an identity provider (IdP) and forwards their inference to model providers. For several request types it resolves a hostname itself, checks the address, and asks the forward proxy to `CONNECT` to that IP. Some proxies reject such requests. Two modes address this, and `NO_PROXY` usually decides between them.

**Pick proxy-only egress** (v2.1.277 or later) when you can run with no proxy exceptions. The gateway passes hostnames to the proxy unresolved, which also suits a pod that reaches other hosts only through the proxy and cannot resolve public DNS names. The mode stays off unless all three of these hold:

- `HTTPS_PROXY` or `HTTP_PROXY` is set.
- Both `NO_PROXY` and `no_proxy` are empty. If your platform injects either into pods, set both to an empty value on the gateway container.
- `CLAUDE_GATEWAY_ALLOW_LOOPBACK` is not turned on.

Use it only with a proxy whose allowlist is at least as strict as the gateway's own check. A proxy that connects wherever it is asked removes the SSRF guard, the gateway's address check, for the traffic it carries.

**Pick connecting to the IdP by hostname** (v2.1.331 or later) when the proxy refuses IP `CONNECT` and you need `NO_PROXY` entries, since those entries rule out proxy-only egress. This mode is narrower. With `CLAUDE_GATEWAY_IDP_CONNECT_BY_HOSTNAME=1`, the gateway still reaches `provider: anthropic` upstreams, their Workload Identity Federation token exchange, and `telemetry.forward_to` by IP address. If you use any of them, the proxy has to allow `CONNECT` to those hosts' IP addresses. The gateway also stops checking what a proxied IdP hostname resolves to, so the proxy must refuse names that resolve to loopback, `0.0.0.0`, link-local, or cloud metadata addresses.